# How to write an `icons` array for an MCP server

These steps follow the Model Context Protocol (MCP) specification, revision 2026-07-28, in which `icons` is an array of `Icon` objects that a server uses to give its tools, prompts, resources or implementation a picture.

1. **Set `src` on every entry.** It is the one required field. It can be an HTTP/HTTPS URL to an image file or a data URI containing base64-encoded image data. Consumers must make sure the URI is HTTPS or `data:` for security reasons, so use one of those two rather than plain HTTP.
2. **Pick formats that clients can draw.** A client that renders icons MUST handle `image/png` and `image/jpeg` (also `image/jpg`). Support for `image/webp` and `image/svg+xml` is a SHOULD, and SVG requires security precautions on the client. A PNG or JPEG entry therefore uses a format that every icon-rendering client must support.
3. **Add `mimeType` when needed.** This optional field covers cases where the server's type is missing or generic.
4. **Declare `sizes`.** Write an array of strings: `["48x48"]` for one size, `["48x48", "96x96"]` for several, or `["any"]` for a scalable format such as SVG. The field is optional.
5. **Optionally set `theme`** to `light` or `dark` to state the background preference.
6. **Offer several entries** if the icon will appear in different display contexts or resolutions. The client should choose the one that best fits its UI.

```json
{
  "icons": [
    {
      "src": "https://example.com/icons/weather-light.png",
      "mimeType": "image/png",
      "sizes": ["48x48", "96x96"],
      "theme": "light"
    },
    {
      "src": "https://example.com/icons/weather-dark.png",
      "mimeType": "image/png",
      "sizes": ["48x48"],
      "theme": "dark"
    },
    {
      "src": "https://example.com/icons/weather.svg",
      "mimeType": "image/svg+xml",
      "sizes": ["any"]
    }
  ]
}
```